When a user clicks "Connect with Zoom" in an app that acts on their behalf, the app has to send them to Zoom to grant permission. It redirects to `https://zoom.us/oauth/authorize` with `response_type=code`, its client ID and its redirect URI in the query string:

```
https://zoom.us/oauth/authorize?response_type=code&client_id={clientId}&redirect_uri={redirectUri}
```

This is the OAuth 2.0 authorization URL as documented by the partner-built Zoom plugin's authentication reference in Anthropic's knowledge-work-plugins GitHub repository.